Project-scoped memory is how the Claude app's memory feature behaves when a user works with projects: Claude creates a separate memory for each project. Product launch planning stays apart from client work, and confidential discussions stay apart from general operations. In its September 11, 2025 announcement, Anthropic described these project boundaries as a safety guardrail that keeps sensitive conversations contained and helps teams manage concurrent initiatives without mixing unrelated details.